**Briefing: where policy-starter looks for model AI policies**

The policy-starter skill, part of the ai-governance-legal plugin in Anthropic's claude-for-legal repository, drafts AI usage policies by adapting published ones. It tells Claude to run web searches for the most recent model policies and guidance before drafting. Which ones to search is derived from `## Regulatory footprint` in the practice profile, the plugin's record of the team's setup, with the warning not to hardcode US sources for a global user. When the footprint is empty or reads `[PLACEHOLDER]`, Claude is to ask which jurisdiction or jurisdictions the organization operates in.

The skill's list by jurisdiction:

- **US:** ABA Formal Opinion 512, state bar guidance (the skill says CA, FL, NY and TX all have published AI guidance), the ILTA model policy, CLOC templates, and peer firms' published AI policies.
- **UK:** Solicitors Regulation Authority risk outlook, Law Society AI principles, ICO AI guidance, Bar Council guidance.
- **EU:** the EU AI Act compliance framework (Article 4 AI literacy, Article 17 quality management), national DPA AI guidance (CNIL, DSB, Garante, AEPD), EDPB guidelines, and EU institutions' AI policies.
- **Australia:** Law Council of Australia AI guidelines, OAIC AI guidance, state law society guidance, Australian AI Ethics Framework.
- **Singapore:** PDPC Model AI Governance Framework, MinLaw guidance, and MAS AI fairness principles (for financial services).
- **Canada:** Law Society of Ontario/BC/Alberta AI guidance, OPC AI guidance, TBS Directive on Automated Decision-Making.

An organization that spans jurisdictions gets every applicable set, with notes on where they diverge. The skill gives three illustrations: the EU requires human oversight documentation that the US doesn't, Australia focuses on voluntary ethics frameworks, and Singapore focuses on sectoral regulation.